A developer at a fintech startup wrote a script that announces "someone changed a setting" whenever a workspace's last-modified time advances. It raises false alarms, and it stayed silent when a Bundle was attached.

Both results match how `updated_at` works. In the `anthropic_beta_claude_tag_slack_workspaces` data source of the Anthropic Terraform provider (public beta), `updated_at` is the time Claude Tag's record of the Slack workspace last changed. It moves on every change to a setting. It can also move when something that no response holds changes, which explains the false alarms. Attaching or detaching a Bundle does not by itself move it, which explains the silence.

A later value therefore means the workspace should be read again, not that a setting changed. His script can treat the newer timestamp as the cue to read again and then compare `settings` with the copy it kept.